# Clinical Protocol Operations and Statistics: Step 4 of the clinical-trial-protocol skill

The clinical-trial-protocol skill, published in Anthropic's `anthropics/life-sciences` repository on GitHub, generates clinical trial protocols for medical devices or drugs. Its fourth step is a subskill titled "Clinical Protocol Operations and Statistics", defined in the file `references/04-protocol-operations.md`. This step produces Sections 8-11 of the protocol. Those four sections bring in efficacy and safety assessments, adverse event reporting, a statistical analysis plan that includes the sample size calculation, regulatory and operational considerations, and references.

The work follows a set order. Step 4 starts by verifying that Step 3 has been completed, and it then performs the sample size calculation. After that it reads the protocol template and the shared guidance, and it synthesizes the operational and statistical content for Sections 8-11. Three closing actions remain: writing the new sections, concatenating every protocol section, and updating both the protocol metadata and the intervention metadata.

One ordering rule is stated in bold in the skill's instructions: "BEFORE generating Section 9, perform sample size calculation." Claude is told to draw two inputs for the calculation from parts of the protocol that already exist. The primary endpoint comes from Section 3 (Objectives and Endpoints), and the study design comes from Section 4 (Study Design).

The protocol text lands in two files in the `waypoints/` directory. Sections 8-11 go into a newly created file, `waypoints/04_protocol_operations.md`. All of the protocol's sections are then joined into `waypoints/02_protocol_draft.md`.